**Q: I assumed Steep or Sorbet would fail CI if my method in the Anthropic Ruby SDK didn't match its type signature. Isn't that their job?**

Not in this repository. Generated code in the Anthropic SDK for Ruby (the `anthropic` gem) exists three times. The Ruby implementation with YARD docs sits in `lib/` and is read by Solargraph. Sorbet signatures sit in `rbi/` for Sorbet and Tapioca, and RBS signatures sit in `sig/` for Steep and ruby-lsp. No tool compares either signature set with `lib/`: `steep check` validates `sig/` on its own, and Sorbet reads `rbi/` and `examples/`. Code review keeps the three in agreement. According to the repository's CLAUDE.md, reviewers regularly catch a keyword present in `lib/` but missing from a signature, or a documented block signature that doesn't match what the code yields.